The 400 error "unexpected `tool_use_id` found in `tool_result` blocks" can appear in the Claude Messages API when the messages that contained an async tool call are gone and a late result arrives for it. Messages go missing, for example, when you trim the history or drop the messages before a `compaction` block. Put them back from your own copy, including the call and its results. With no copy, drop every result of that call.